**Q: We're bumping every deployment from Claude Opus 5.5 to Claude Opus 5.6 next sprint. All of them set a task budget. Any deployment I should hold back?**

Hold back anything on Microsoft Foundry (hosted on Azure). For task budgets (beta), that hosting lists three Opus models only: Claude Opus 5.5, Claude Opus 5 and Claude Opus 4.8. Staying on Opus 5.5 there keeps you on a listed model.

Claude Opus 5.6 is listed for task budgets on the Claude API, Claude Platform on AWS, Claude Models on Google Cloud (both Anthropic managed and Google managed) and Microsoft Foundry (hosted on Anthropic), so those deployments can move. The budget remains an advisory token total for the agentic loop, set in the Messages API's `output_config.task_budget` with the `task-budgets-2026-03-13` header.